A trivia-night app wants its question-writing agent to confirm answers against public web pages. The developer is drafting a request to open the agent server's firewall to the whole internet.

That request isn't needed for the built-in web tools of self-hosted Claude Managed Agents. Web search and web fetch are run by the inference provider, the service that answers the server's model calls, where that provider offers them. The server makes no connection of its own for either tool, so enabling them adds no outbound destination to the server's firewall rules.

Two things do need attention. First, confirm that the configured provider offers web search and web fetch. Second, turn on the web tools in the server's settings, because both stay off until you do.